Reusing a stream handler's string comparisons in a webhook handler can produce checks that never match. Claude Managed Agents (beta) keeps its webhook event types apart from its session stream event types, and not every name is the same in both sets. For a session that goes idle, the stream's spelling is `session.status_idle`, whereas a webhook handler needs to look for `session.status_idled`.